A hobbyist starts Anthropic's computer use demo in a container, opens the page, and finds no chat to type into. He assumes his latest edit broke the interface.

The `verify` skill in the `computer-use-demo` directory of the claude-quickstarts repository lists a likelier cause among its gotchas. The Streamlit sidebar requires a non-empty API key for the Anthropic provider before it renders the chat. Setting `ANTHROPIC_API_KEY` in the container environment pre-fills that field.

The skill's run command passes the key in from the shell:

```sh
docker run -d --name cu-verify \
  -e ANTHROPIC_API_KEY=$ANTHROPIC_API_KEY -e WIDTH=1024 -e HEIGHT=768 \
  -p 18501:8501 -p 18080:8080 -p 16080:6080 computer-use-demo:verify
```

He should check that the variable has a value in his shell and then recreate the container. This also matters for scripted runs, because the skill's `drive.py` Playwright script types its prompt into the chat input.